**Managed settings that do not stop a Claude-written mod from turning on**

An administrator who has set managed `allowUnsandboxedCommands: false` or `allowManagedDomainsOnly` should not expect either one to bring up a question before a mod that Claude wrote turns on in auto or bypass mode. The mode where such a mod stays unloaded is `dontAsk`. These rules for mods that Claude writes were introduced in Claude Code 2.1.321.